**Yesterday's customization is missing today**

On Monday, Farid had Claude add the git branch above his Claude Code prompt. On Tuesday he started a fresh session for an infrastructure ticket, and the branch name was gone. He has started saving the original request in a note so he can ask again each morning.

Claude built him a mod, a Claude Code plugin whose code runs on events (v2.1.287 or later). A mod Claude wrote loads only in the session that made it. It also won't stay on disk forever: Claude Code deletes that session's mods folder, `~/.claude/dev-mods/` followed by the session's ID, once it is older than the `cleanupPeriodDays` setting.

To keep the mod, Farid copies its directory out of the mods folder to a place of his own, such as `~/mods/git-branch`. He can then load it with `claude --plugin-dir ~/mods/git-branch`.